`anthropic-workspace-id` is the header that names a workspace when a Claude API key is not scoped to one workspace. In the Anthropic Java SDK it is set on the client builder with `.putHeader(...)`, and its value is a workspace ID of the form `wrkspc_...`. Calling `.fromEnv()` on the same builder still loads credentials from the environment.

```java
AnthropicClient client = AnthropicOkHttpClient.builder()
    .fromEnv()
    .putHeader("anthropic-workspace-id", "wrkspc_...")
    .build();
```